**Q: I'd like prompt caching, but I don't want to pick the cache point myself. Can the Claude API choose?**

It can, through automatic caching. Prompt caching stores the prefix of a request, the part up to a cache point, so that reading it again costs far less. The manual approach is to mark that point yourself, for example by putting `cache_control` on the last tool in your list.

With automatic caching, you put one `cache_control` field at the top level of the Messages API request, and the API places the cache point for you. Once caching is on, `input_tokens` leaves out the cached prefix, and changing any tool definition loses the whole cache.